Base64 is the only document source that Claude's token counting endpoint (`messages/count_tokens`) supports for PDFs. A `document` block whose source type is `url` or `file` returns an `invalid_request_error` here, even though the Messages API accepts both. Encoding the file doesn't relax any other rule: a base64 PDF sent for counting has to meet the same PDF requirements that the Messages API applies.